**Which controls do we simply lose in Claude Enterprise?**

*Before I sign off on moving Claude Desktop from our cloud provider to Claude Enterprise, is there anything we enforce today that has no equivalent afterward?*

Yes. Three controls have no replacement: telemetry opt-outs, the egress list for Code sessions, and managed MCP servers that run locally.

Task retention is a conditional fourth. It has no replacement unless your organization has the HIPAA configuration applied. With that configuration, `cleanupPeriodDays` covers tasks too, including migrated chats, which arrive as tasks. Claude Desktop then deletes migrated items inactive for longer than that many days (30 by default), starred ones included, without showing users a message.